Sending a different API version does not avoid the breaking changes, meaning changes that can force existing code to be updated, in one set of Anthropic releases. Those changes belong to the releases themselves and hold for any API version that is sent. Anthropic's changelog gives this warning about the new major versions of its client SDKs and the ant command-line interface, including Java SDK 3.0.0 and ant CLI 2.0.0, which came out with API version 2026-10-21.